**Q: We run Claude through our own LLM gateway. Does Claude for Outlook still need Microsoft Graph consent, and does the gateway see the token?**

Consent is needed whichever platform serves the model, because Claude for Outlook reads mail and calendar data through Microsoft Graph. It is a one-time, tenant-wide grant, and a Global Administrator or a Cloud Application Administrator must give it. Complete it before deployment so that users are not prompted individually. As for the token, your gateway never receives it. The Graph token stays in the user's Outlook client and is never sent to your gateway or to Anthropic.